**Capacity planning question: if we stay inside our tier's rate limits and spend cap on Claude Platform on AWS, is there anything else that constrains us?**

Yes, ramp limits. Your usage tier supplies two constraints, the rate limits and the monthly spend cap, and Claude Platform on AWS is also subject to ramp limits on top of those. They cap how fast your organization's token usage on a model can grow.

The spend cap concerns your total for the calendar month, while a ramp limit concerns the speed of growth in usage on a model. If you intend to move a large workload onto a model, account for how quickly token usage will rise as well as the level it ends up at.